**From description to domain: a Sitelas site in sequence**

Suppose a piano teacher wants a website. One option in the Claude marketplace is Sitelas, a plugin for building, editing and publishing real websites from the conversation. The stages below apply what the Sitelas listing says to the teacher's case.

1. **Description.** The teacher explains in the conversation what the site should be, for example a site that presents the lessons on offer.
2. **Design, writing and hosting.** According to the listing, Sitelas designs the site and writes it, and hosting is also the plugin's job.
3. **Approval and publication.** The listing makes publishing conditional on the user's approval. Sitelas publishes the site when the teacher approves it.
4. **Help after publication.** The listing says that Sitelas then helps with three further tasks:
   - editing the site, for instance when the teacher wants to change the wording about lessons;
   - answering the site's contact-form messages, such as a question from a prospective student;
   - connecting the user's own domain, which here is a web address that belongs to the teacher.

The listing words the two phases differently. Up to publication, Sitelas "designs, writes, hosts and publishes" the site. Afterward it "helps you" with edits, contact-form replies and the domain connection.